**`terraform import` and other fixes for a failed apply**

`terraform import` is one fix when your own AWS account already has the bucket from an earlier apply during customer-owned storage setup for Enterprise Frontier Safeguards (EFS, in beta). Keep the name, and either import or restore the folder's state. If another AWS account has the name, Terraform creates nothing and rerunning doesn't help: delete the storage destination, connect a new one with another bucket name, and apply with the commands that the **Connect storage** dialog gives for it. A first apply that fails partway only needs the same apply again to create what's missing.